**The curl example for List Compliance Role Permissions**

The documented curl example for List Compliance Role Permissions, an endpoint of the Claude Compliance API, sends a request to `api.anthropic.com` with two headers. One sets `anthropic-version` to `2026-10-21`. The other is an `Authorization` header that passes `$ANTHROPIC_COMPLIANCE_API_KEY` as a Bearer token. The shell variables `$ORG_UUID` and `$ROLE_ID` fill in the path.

```bash
curl https://api.anthropic.com/v1/compliance/organizations/$ORG_UUID/roles/$ROLE_ID/permissions \
    -H 'anthropic-version: 2026-10-21' \
    -H "Authorization: Bearer $ANTHROPIC_COMPLIANCE_API_KEY"
```